**New to tool use with thinking. When I return my tool's output to Claude, can I send only the `tool_use` block from its last message? The thinking part looks like dead weight.**

Send the entire assistant message back unchanged. Include every `thinking` block and every `redacted_thinking` block, in the order the Claude API returned them.

The reason is that a tool result doesn't begin a fresh response. Claude is carrying on with the same response, and it needs the reasoning that led it to make the call. With the message intact, Claude continues from that reasoning.

If you would rather not manage this by hand, the tool runner returns these blocks to the API for you.